**A conversation before creating a Claude deployment in Microsoft Foundry**

*Priya is about to deploy a Claude model in Microsoft Foundry and asks her colleague Marek to look over the plan.*

**Priya:** I prototyped with cURL. Does going through Foundry limit how we call Claude?

**Marek:** Direct HTTP requests work, and so do Anthropic's client SDKs and the `ant` CLI. The endpoints and authentication are Azure-native. Features such as the 1M-token context window are available as well.

**Priya:** There are two hosting options. Which is the usual one?

**Marek:** Hosted on Azure is recommended for most workloads. Check the model first, because it covers only some Opus, Sonnet, and Haiku models. Hosted on Anthropic has all the Claude models available on Foundry, and it is meant for workloads that need a model or feature available only with Anthropic hosting.

**Priya:** I wrote down Claude Opus 5.6 with the US Data Zone Standard deployment type.

**Marek:** Those two don't fit together. Claude Opus 5.6 is hosted on Anthropic only, and Anthropic hosting offers just Global Standard. Azure hosting offers Global Standard and US Data Zone Standard. Either keep Claude Opus 5.6 on Global Standard, after checking its data retention requirement, or pick a model hosted on Azure.

**Priya:** Since we buy it through Microsoft, do Anthropic's terms still matter?

**Marek:** They do. Customers using Claude through Foundry are subject to Anthropic's data use terms. Anthropic is an independent processor for Microsoft and provides its safety and data commitments. Any customer with data retention or HIPAA requirements should read the data handling terms for Claude in Microsoft Foundry before sending data.